**Seeing which tool was called, with what arguments, in Inference hooks**

When a verdict depends on a tool call, the AI security server behind a Claude Enterprise organization's Inference hooks can read the tool's name from `tool_name` and the model's arguments from `input`. The call's `id` links it to its result. Who runs or provides the tool is reported in `tool_info`, but only in tool call frames (top-level `type` of `"tool_call"`). Test for that key's presence, since other frames omit it and it never takes the value `null`. All four fields belong to the content block whose `type` is `tool_use`.